After the user's opening prompt, a computer use session on the Claude API proceeds between the application and the model alone. `claude-opus-5-6`, given `computer_toolset_20260801`, requests actions; the application runs them and reports back; the model reviews what happened. Each further `tool_use` value in `stop_reason` means another round of calls to run, and the rounds finish when the model answers the user with text. That repetition of running calls and analyzing results is called the agent loop.